**Which file types can I upload for the code execution tool? I have spreadsheets, some screenshots and a few scripts.**

Those all fit the supported categories, provided the screenshots use a listed image format. The Claude API's code execution tool, which runs code in a sandboxed container on Anthropic's infrastructure, supports three groups of uploads:

| Type | Formats |
| --- | --- |
| Data | CSV, Excel (.xlsx/.xls), JSON, XML |
| Images | JPEG, PNG, GIF, WebP |
| Text | .txt, .md, .py, .js, etc. |

Your spreadsheets count as data files in either .xlsx or .xls form. PNG or JPEG screenshots fall under images, and .py or .js scripts are text files.